**Why does the sync job turn up in the marketing team's workspace?**

A bookstore chain's inventory job signs in to Claude Platform and works in a workspace that appears nowhere in the Terraform configuration. The developer ran `terraform plan`, which reported no changes.

With the Anthropic Terraform provider, that result is expected when someone enables a federation rule (`anthropic_federation_rule`) in another workspace outside Terraform. Terraform does nothing about it, and the rule stays enabled there. A refresh-only plan does reveal it:

```bash
terraform plan -refresh-only
```

The added workspace appears in the rule's `workspace_ids` attribute. Run this command before the next `terraform apply`, because that apply saves the new list in state and no later plan shows the change. If the rule has `applies_to_all_workspaces` set to `true`, it is enabled in every workspace anyway, and the outside change only edited the list.